**How Claude's prompt cache is stored and shared**

Prompt caching on the Claude API lets a request resume from a prompt prefix that an earlier request already processed. Which earlier requests count depends on where they were sent from and on what they contained.

The outer boundary is the organization. Two organizations never share a cache entry, even when they happen to send exactly the same prompt. This rule holds on every platform.

Some platforms draw a second boundary inside the organization, at the workspace:

| Platform | Cache isolation |
|---|---|
| Claude API | Organization and workspace |
| Claude Platform on AWS | Organization and workspace |
| Microsoft Foundry | Organization and workspace |
| Amazon Bedrock | Organization only |
| Claude Models on Google Cloud (Google managed) | Organization only |

Where workspace isolation applies, each workspace builds a cache of its own. An entry written from one workspace is not read by a request from another workspace of the same organization.

Within the right boundary, a hit still needs an exact match. Every prompt segment up to and including the block marked with `cache_control` has to be 100 percent identical, and that covers images as well as text. A prefix that is merely similar does not hit.

Caching acts only on the input side. It does not influence how output tokens are generated, so the response to a cached request is identical to the response that the request would receive without prompt caching.